Release 3.0.0 is the cutoff for using the Claude Enterprise tunnel-checking instructions on a research preview MCP tunnel. Below that release they don't apply, and the options are to upgrade from research preview or to reach your Anthropic account team. To tell whether the cutoff affects you, open the tunnel's page in claude.ai: a **Beta** badge, a **Beta token**, or a missing **Connect tokens** section marks the tunnel as research preview.